A chat panel in a code editor prints Claude's first sentence, something like "let me take a look at the file," and then sits idle. The developer's code displays the first content block and ignores the rest.

Claude was calling the text editor tool (`str_replace_based_edit_tool`) on the Claude API. When that happens, the Messages API response has `stop_reason: "tool_use"`, and its content includes a `tool_use` block with an `id`, the tool's `name` and an `input`. A text block may come before it, as in this abridged response from `claude-opus-5-6`:

```json
{
  "model": "claude-opus-5-6",
  "stop_reason": "tool_use",
  "role": "assistant",
  "content": [
    {"type": "text", "text": "First, let me take a look at the file."},
    {
      "type": "tool_use",
      "id": "toolu_01AbCdEfGhIjKlMnOpQrStU",
      "name": "str_replace_based_edit_tool",
      "input": {"command": "view", "path": "primes.py"}
    }
  ]
}
```

The panel should check `stop_reason`, search all content blocks for `tool_use`, and run the command in `input`.